Splitting Safety Cases review by workspace or by region is not something an IAM policy can do on Claude Platform on AWS. A grant reaches the Safety Cases of the entire organization, meaning the reviews of messages that automated safety monitoring flagged, so it should go only to principals trusted with all of those cases and messages. The reason is account scope: the `RevealAccountComplianceReview` actions for cases, notices, and items, along with `RespondToAccountComplianceReviewCase`, all take `Resource: "*"`.